"Capture as intent.md" is the play for Stage 1: Plan in Anthropic's AI-native SDLC playbook, a guide to the software development lifecycle written by Louis Claxton and dated August 21, 2026. The play has intent recorded once, in the words of the person who originated it. The result is a markdown proto-spec, saved as `intent.md` and kept under version control, that states what is wanted, why it is wanted and which constraints apply. The following stage can consume the file immediately.